One exclusion is enough to stop a fetch in Claude Managed Agents once an organization restricts domains. Suppose both the organization's list and the tool's list permit `docs.example.com`, but that page redirects to a host that one of them excludes: `web_fetch` returns an error result. Search is narrowed in a matching way, since `web_search` shows a result only if both lists allow it. The list working alongside the tool's own is the organization's domain restrictions, part of its settings on the Claude Console's Capabilities page.